Shared responsibility is the model that governs security for Claude Managed Agents self-hosted sandbox environments, a beta feature. The architecture is split: Anthropic runs the agent and stores skills and memory stores, while your infrastructure runs the environment worker, executes tool calls, and holds a copy of those skills and memory stores for the session. Anthropic's "Security model" guide for self-hosted sandboxes describes this shared responsibility model.